**Q: My MCP client already asks users to confirm sensitive calls. What else does the spec want from the client side, security-wise?**

Besides confirmation prompts and showing tool inputs to the user before calling the server, the Model Context Protocol (MCP) specification 2026-07-28 lists four more things that clients SHOULD do for tools:

- Validate tool results before passing them to the LLM.
- Follow the `$ref` resolution requirements when validating tool inputs and outputs against `inputSchema` and `outputSchema`, the schemas that describe a tool's arguments and its structured results.
- Implement timeouts for tool calls.
- Log tool usage for audit purposes.

All four carry the SHOULD keyword. Servers have their own MUST-level list, which covers input validation, access controls, rate limiting and output sanitization.